Noor, a cloud engineer at a retailer, reaches Claude through her company's AWS setup. A colleague's snippet for removing a stored file uses an Anthropic bearer key, while she works with AWS credentials.

On Claude Platform on AWS, the Files API's Delete File call (beta reference) goes to a regional AWS host and is signed with AWS SigV4, the request-signing scheme that curl applies through `--aws-sigv4`. The request also names the workspace in a header:

```bash
curl https://aws-external-anthropic.$AWS_REGION.api.aws/v1/files/$FILE_ID \
    -X DELETE \
    -H 'anthropic-version: 2026-10-21' \
    --aws-sigv4 "aws:amz:$AWS_REGION:aws-external-anthropic" \
    --user "$AWS_ACCESS_KEY_ID:$AWS_SECRET_ACCESS_KEY" \
    -H "x-amz-security-token: $AWS_SESSION_TOKEN" \
    -H "anthropic-workspace-id: $ANTHROPIC_AWS_WORKSPACE_ID"
```

The region appears twice, in the host and in the signing string. The access key ID and secret go to `--user`, joined by a colon. The session token travels in `x-amz-security-token`, and the workspace ID in `anthropic-workspace-id`.